Two events with different IDs can still be the same reply. In Claude Managed Agents (beta), a client's answer to a subagent's tool call can appear both on the subagent's own thread and on the primary thread, the session-level stream, and each copy can carry its own `id`. A log viewer that merges both streams therefore pairs them by other fields. It checks that `type` is equal (`user.tool_confirmation` or `user.custom_tool_result`) and that the referenced call is equal, using `tool_use_id` or `custom_tool_use_id`.